**Why Claude Code names a write's destination and waits**

Claude Code may stop before a shell write, state where the data would land, and wait for a person. One cause is a symlink committed to the repository that carries the write onto a sensitive file or out of the working tree. Lines with a `~` target are included. This handling of repo-committed symlink writes dates from version 2.1.287 (October 1, 2026).